**Q: If I switch `MCP_INSPECTOR_SECRET_STORE` between values, do my saved secrets follow me each way?**

They move in one direction only. That variable forces the MCP Inspector's secret store, the place where it keeps OAuth tokens, client secrets and stdio `env` values, to `keyring`, `file` or `memory`. Setting it to `keyring` hands the secrets file's contents over to the OS keychain:

```bash
MCP_INSPECTOR_SECRET_STORE=keyring mcp-inspector
```

This is the same hand-off that happens when a keychain becomes available on its own. Existing keychain values win, the file is deleted only once every entry is accounted for, and a file that can't be decrypted stays put. Choosing `file` or `memory` never copies anything out of the keychain.